**Q: My MCP server just takes an API key, no OAuth. Simplest way to give it to a Claude Managed Agents session in Python?**

Use a `static_bearer` credential. In Claude Managed Agents (beta), this vault credential type is for MCP servers that accept a fixed bearer token, such as an API key or a personal access token. It needs no refresh flow.

This Python SDK example adds a Linear key to `vault`, an end user's credential collection created with `client.beta.vaults.create`:

```python
bearer_credential = client.beta.vaults.credentials.create(
    vault_id=vault.id,
    display_name="Linear API key",
    auth={
        "type": "static_bearer",
        "mcp_server_url": "https://mcp.linear.app/mcp",
        "token": "lin_api_your_linear_key",
    },
)
```

When the agent connects to the server at that `mcp_server_url` during a session, the token is injected automatically.